The Zoom plugin is a partner-built Claude plugin kept in the anthropics/knowledge-work-plugins GitHub repository, under `partner-built/zoom-plugin`. Among its skills is cobrowse-sdk, which includes a troubleshooting file titled "Common Issues" at `skills/cobrowse-sdk/troubleshooting/common-issues.md`. That file opens with a short list of quick diagnostics for Zoom CoBrowse SDK problems and then works through individual problems, each described as a symptom followed by its fix.